**Bitmovin connector: filter, metric and license tools for Observability**

The Bitmovin connector for Claude lists five Observability tools that concern filters, metrics and licenses. Two are for filters, two are for metrics and one is for licenses:

```
observability_getAvailableFilters
observability_searchFilters
observability_getAvailableMetrics
observability_searchMetrics
observability_peekAllLicenses
```

Filters and metrics each have a matching pair, one name built on "getAvailable" and the other on "search".